The head of digital at a garden centre faces a question that no single report settles. Sales from the website are down, and the cause might lie in search visibility, slow pages, the shop's local listing or visitor behaviour. Working it out means several steps across several tools.

For work of that kind, the Windsor.ai for Web Analytics plugin for Claude includes web-analytics-analyst. The plugin's marketplace listing describes it as a web analytics and SEO analyst for Windsor.ai and says to use it for multi-step work. Its range covers GA4 (Google Analytics 4), Search Console, Google Business Profile, Bing Webmaster Tools, PageSpeed Insights and the SEO and product analytics tools. Because her question spans visitor data, search data, the business profile and page speed, web-analytics-analyst is the part of the plugin that the listing points her to.